Some plugins alter the behavior of Claude Code, and some draw a user interface of their own. Anthropic's DevRel team groups such plugins under a single name in its GitHub playground, anthropics/claude-code-playground, and gives each one a separate folder inside `claude-code/mods/`. The name the repository uses for them is mods.